InfiniteWatch MCP, the connector that brings customer interaction data from voice calls, text conversations and web sessions into Claude, provides eight tools. Its Claude marketplace listing names them as follows:

- `analyze_trend`
- `ask_how_to`
- `ask_infinitewatch`
- `compare_channels`
- `diagnose_issue`
- `get_examples`
- `get_insights`
- `summarize_interaction`